**Which errors should my sync script expect after renames and transfers on GitHub?**

*It writes a saved repository list to a Claude Tag Bundle.*

The Claude Tag API (beta, Claude Enterprise only) refuses a former name, and the error reflects what changed:

| Change on GitHub | Response |
| --- | --- |
| Repository renamed | `400` with `repository_renamed` |
| Repository transferred to another connected GitHub organization | Can be the same error |
| GitHub organization renamed | `repository_not_available` for its former `owner/*` entry |

Don't rely on the refusal as a safety net, though. There are exceptions when something else has taken the old name. If the API accepts a former name in such a case, the Bundle can end up granting access to a different repository than the one you meant.